**Using bundle credentials on your own runners**

Teams that run PR Steward in a self-hosted environment face one more requirement before it can use credentials from a Claude Tag bundle. PR Steward commits fixes to pull requests, and building or testing that code may call for a login, such as one for a private package registry, kept in a bundle that is turned on for it. In the self-hosted case, access to that bundle works solely through a self-hosted Agent Proxy.